Aisha, a technical writer, likes to keep all of her working material under one notes folder. She wants what Claude Code remembers on its own to be stored there too, and for one throwaway demo repository she would rather switch that feature off.

The feature is auto memory, and Claude Code has two settings for it. `autoMemoryDirectory` stores auto memory in a directory she chooses, which can be her notes folder. `autoMemoryEnabled` turns auto memory off or on.

Each key has the scope `Any file`, covering the user file `~/.claude/settings.json`, the project file `.claude/settings.json`, the local file `.claude/settings.local.json`, and organization-deployed managed settings. Aisha can put `autoMemoryDirectory` in her user file and use `autoMemoryEnabled` in the demo repository's local file.